# Questions and answers: MCP authorization extensions

**What is an MCP authorization extension?**
The core authorization specification of the Model Context Protocol (MCP), version 2026-07-28, defines an OAuth 2.1-based flow for HTTP-based transports. Several extensions to that core define additional authorization mechanisms. Four properties describe them all: optional, additive, composable and versioned independently.

**Where are the supported extensions listed?**
In the MCP Authorization Extensions repository, at https://github.com/modelcontextprotocol/ext-auth.

**Does a client or server have to implement them?**
No. Adoption is a choice left to each implementation, which is the meaning of "optional".

**Will adopting an extension change how the core protocol behaves?**
It will not. Extensions are additive, so they introduce new capabilities while core protocol behavior is preserved. Nothing in the core functionality is modified or broken by an extension.

**Can one implementation use two or more extensions together?**
Yes. The extensions are modular and are designed to work alongside one another without conflicts. This composability allows an implementation to adopt several at the same time instead of picking only one.

**Do extensions carry the same version as the core specification?**
Not necessarily. Extensions follow the core MCP versioning cycle, but an extension may adopt its own independent versioning when that is needed. A developer who knows the core version in use, such as 2026-07-28, cannot assume from that alone how a given extension is versioned.